Switch the old credential off, watch whether requests still go through, and only afterward remove it. Claude Platform uses that sequence to retire a legacy workspace key once a personal or service account key has taken its place. The switching off and the removal correspond to **Disable** and **Delete** in the Claude Console, both found at `platform.claude.com/keys/api-keys`. If requests fail after the key is disabled, **Re-enable** brings it back, provided **Allow creating new API keys** is not turned off. A deleted key cannot be restored.